**Q: I heard Anthropic put out faster builds of protein modeling tools. Presumably they get regular updates, so I can count on fixes landing?**

The builds exist, but they are not maintained. Anthropic's September 2026 research post on biomolecular modeling links to a public release of accelerated builds at `github.com/anthropics/uplifting-biomolecular-modeling`. It contains one kit per tool, 36 kits in all.

According to Anthropic's Binder Gauntlet guide, which points to these kits for its binder-design workflow, the release dates from 17 September 2026 and is published as-is. It had not changed by 27 October 2026. The same guide tells users to record the builds they use in their run notes.